**Q: Building error handling for Add Project Tag Value. Where's the error code in the body, and which codes should I expect?**

Read `error.details.error_code` in the response body. The Add Project Tag Value endpoint of the Claude Admin API has six specific codes. Five come with HTTP `400`:

- `cmek_key_disabled`
- `invalid_tag_value`
- `tag_key_archived`
- `tag_key_not_list`
- `too_many_listed_tag_values`

The sixth, `sandbox_egress_restricted`, comes with HTTP `403`. The endpoint can also return the general HTTP errors, so keep a fallback branch for those. Because project tags are in beta for eligible Claude Enterprise organizations, a request that lacks `anthropic-beta: ce-project-tags-2026-10-09`, or comes from an organization without access, returns `404`.